When you start a cloud review of a `github.com` pull request from Claude Code and want the finished findings posted to that PR, you can have the posting option preselected in the launch dialog. The `/code-review` flag for this is `--post`, used together with the `ultra` argument that selects the cloud review (ultrareview). Claude Code must be v2.1.227 or later. On Amazon Bedrock, Google Cloud's Agent Platform and Microsoft Foundry, ultrareview isn't available, and `/code-review ultra` runs a local review instead.